**Before I switch models, should I check whether the new one can enforce tool schemas? I use `strict: true` with Claude's Messages API.**

You don't need a compatibility check for this feature. Strict tool use, which makes Claude's tool inputs follow the JSON Schema you supply, is available on all models through the Messages API at `/v1/messages`. You turn it on per tool, as in this Python SDK tool definition:

```python
{
    "name": "search_hotels",
    "strict": True,
    "input_schema": {
        "type": "object",
        "properties": {"city": {"type": "string"}},
        "required": ["city"],
        "additionalProperties": False,
    },
}
```

The feature is also eligible for HIPAA readiness, with one condition: protected health information (PHI) must not be included in the JSON schema definitions.